**Command position and arguments in Claude Code**

A Claude Code command is recognized only when it stands at the start of your message. Whatever text comes after the command name is passed to the command as its arguments. In this message, `/code-review` is the command and `high 1234` is its argument text:

```
/code-review high 1234
```

The same command name placed in the middle or at the end of a message is not treated as a command.